"Progressive disclosure" names the way Claude loads the contents of an Agent Skill, a directory of instructions and resources. Information enters in stages, as it is needed, instead of consuming context upfront. A Skill can contain three types of content, and each type is loaded at a different time. The filesystem-based architecture of Agent Skills is what allows this staging.